# Worked example: a form-layout step that uses Claude's vision

An author is building an Agent Skill (instructions plus scripts that Claude runs in a code execution environment) to work with PDF forms. The Skill has to learn where each field sits and what type it is. A PDF can be rendered as images, and whenever inputs can be, the Skill should have Claude analyze them visually. Claude's vision capabilities help with layouts and structures.

The author adds this to the instructions:

````markdown
## Form layout analysis

1. Convert PDF to images:
   ```bash
   python scripts/pdf_to_images.py form.pdf
   ```

2. Analyze each page image to identify form fields
3. Claude can see field locations and types visually
````

Three follow-up tasks remain.

First, `pdf_to_images.py` is not supplied by the platform, so the author writes it and places it under `scripts/`.

Second, the intent for the script has to be unambiguous. Step 1 gives a command to execute. In prose, the same distinction is carried by the verb: "Run `analyze_form.py` to extract fields" asks for execution, while "See `analyze_form.py` for the extraction algorithm" asks Claude to read the file as reference.

Third, whatever packages the conversion script needs are listed in `SKILL.md` and verified as available in the Code execution tool documentation. The target platform decides how much this matters. On claude.ai, a Skill can install from npm and PyPI and pull from GitHub repositories. On the Claude API, there is neither network access nor runtime package installation.